Progress stops on a construction cost estimate, and the site manager's screen says only "paused". Three agents are pricing lumber, labor and equipment, and the developer wants the screen to name the one that needs an answer.

Claude Managed Agents (beta, header `managed-agents-2026-04-01`) reports this on the primary thread, the session-level event stream. Look for a `session.thread_status_idle` event whose `stop_reason` has the type `requires_action`, which means that a thread is waiting on your client:

```json
{
  "type": "session.thread_status_idle",
  "id": "sevt_01ABC...",
  "session_thread_id": "sthr_01DEF...",
  "agent_name": "lumber-pricer",
  "stop_reason": {
    "type": "requires_action",
    "event_ids": ["sevt_01XYZ..."]
  }
}
```

Show `agent_name` on the screen, and keep `session_thread_id` to identify the exact thread, since several copies of one subagent can run. The `event_ids` array lists the calls to answer. This idle event can arrive before those calls' own events, and confirming a call that early can return a 400 error.